Deciding that a supplier caused a defect depends on evidence about lots and material receipts. If NetSuite or Infor M3, the ERP systems that supply this evidence, is not available, such a determination usually cannot be made. The expected response is to report that limit openly, with no attempt to arrive at the same conclusion from thinner support. Claude receives this instruction from the `root-cause-capa` skill in Anthropic's Claude for Manufacturing plugin.